A line such as "AI contributed to this work" leaves readers with no useful information. They learn something when the author lists the actual tasks, for instance that Claude handled research synthesis and editing, or that it helped with drafting, data analysis, or formatting. Naming tasks this way fulfills the "what AI assisted with" element of an AI diligence statement, the disclosure in which an author explains AI's role and takes responsibility for the output.